"Code Review feedback" is a section of the Claude Code Review analytics dashboard, which is located at claude.ai/analytics/code-review. Its figure is a count of review comments that were auto-resolved, meaning resolved automatically because a developer addressed the issue that the comment raised. Findings sorted by severity level are shown separately, under Code Review findings.